**Q: I've shipped software for years but never read the fine print. How does GPLv3 draw the line between source and everything else, and when does it treat an interface as standard?**

The GNU General Public License version 3 defines "source code" as the preferred form of a work for making modifications to it, and "object code" as any non-source form of a work. A "Standard Interface" qualifies in one of two ways. It is either an official standard defined by a recognized standards body or, for interfaces specified for a particular programming language, one that is widely used among developers working in that language. All three definitions sit under the heading "1. Source Code." in the license text, which Anthropic's anthropics/skills repository reproduces in `THIRD_PARTY_NOTICES.md` for FFmpeg 7.0.2.